**Lookup order for existing report definitions in report-builder?**

There are three places, checked in a fixed sequence. The report-builder skill in Anthropic's small-business plugin has Claude look first in `saved_reports.md`, the skill's own reference file of definitions the owner has built. Second comes `report-definitions.md` in the working directory, which is the fallback file Claude writes when `saved_reports.md` can't be written to, as often happens when the skill folder is read-only in an installed runtime. Last, Claude checks anything the owner attached, such as a copy of `report-definitions.md` dropped back into the chat.